**Runbook: a Claude Managed Agents tool call is waiting for approval (Java SDK)**

*When this applies.* The agent's toolset uses the `auto` permission policy, written in Java as `BetaManagedAgentsAutoPolicy`. With that policy in place, a tool call by the agent can stop and wait until the developer approves or refuses it. Code that sets the policy depends on version 2.63.0 or later of the Anthropic Java SDK (`com.anthropic:anthropic-java`).

*Step 1: locate the session.* A session is started from an existing agent with `client.beta().sessions().create(...)`. The object that call returns gives its ID through `session.id()`, and appending the ID to a fixed prefix produces the trace URL:

```java
System.out.println("Trace: https://platform.claude.com/workspaces/default/agents/sessions/" + session.id());
```

The `default` segment is correct only for an API key in the Default workspace. A key from any other workspace needs that workspace's ID in its place.

*Step 2: find the code that answers.* The reply to a paused call comes from the event loop that streams the session's events. Look there first when a call is left waiting.

*Step 3: choose the answer.*

- If a person is watching the run, that person decides on each paused call.
- If nobody is watching, the loop answers `deny`.

*What not to do.* Never make the loop answer `allow` to every paused call, even as a quick way to get a stalled run moving.

*Step 4: check the build before redeploying.* Any service that creates agents with `BetaManagedAgentsAutoPolicy` must declare an `anthropic-java` version of at least 2.63.0; version 3.24.0 meets that requirement.